**An error or a pre-filled search when resuming by name**

If an attempt to switch Claude Code sessions by name from inside a conversation ends in an error, the name may be ambiguous. That is how `/resume <name>` responds to ambiguity, and the way forward is a bare `/resume`, which brings up the interactive session picker. The shell route treats the same situation differently. There the picker appears on its own with the typed name entered as the search term, which is the behavior of `claude --resume <name>`.